Before approving a charting add-on that the controlling team asked for, an IT administrator named Ingrid keeps a short list of each add-on and the address it talks to. She needs to fill in one line for the new request.

The request is for the Zebra BI plugin in the Claude marketplace. The plugin includes the Zebra BI MCP connector, which the listing names "Zebra Bi" under what's included, and that connector connects to `mcp.zebrabi.com`. Ingrid writes that address on her list. The rest of the plugin consists of skills that put the connector to work, producing interactive IBCS-style charts and tables of business data, variance explanations and data stories.